`{type: "disabled"}` is the `thinking` value that switches thinking off on Claude Haiku 5.5, where thinking otherwise runs by default:

```
thinking: {type: "disabled"}
```

The model accepts it only when `effort` is `high` or below. A separate setting governs visibility. Claude Haiku 5.5 leaves thinking text out of its responses unless the request includes `display: "summarized"`, and that setting returns summaries of the thinking.